The redirect URI list of a live Sign in with Claude OAuth app (beta) accepts three kinds of edits that need no domain proof and start no review. You can add a URI on `localhost`, `127.0.0.1`, or `[::1]`, you can remove URIs, and you can change their order. This holds only while the app has no review in progress. Once one is underway, any redirect URI change needs the homepage on a proven domain.